"Our goal is fully autonomous systems, reducing millions of exploitable issues toward zero." The company behind that aim was exploring Claude-powered agents that imitate sophisticated attackers by chaining misconfigurations and privilege escalations, so that attack paths are found before adversaries find them. This offensive security simulation was one of two planned capabilities, alongside fully autonomous remediation with minimal intervention. The statement came from Geng Sng, CTO of Cogent, in the claude.com case study of the startup.